A chief investment officer reviewing the quant group's year asks two things about its use of an AI model: what changed in how researchers spend their days, and whether the performance numbers can be trusted when so many more ideas get tested.

Anthropic's guide "The AI Investment Firm" addresses both in the outcome it states for Claude in quantitative research. On time, the guide says researchers spend more of it judging which ideas deserve capital, because Claude handles more of the data exploration, feature engineering, and testing. On the numbers, it says every trial is logged, so the reported statistics are adjusted for the number of tests run. In the guide's account, then, the figures that reach the CIO take account of how many trials lie behind them, and the judgment about capital remains the researchers' work.